A product analyst's administrator has set the strictest cloud call blocking available and tells the team that Claude's BigQuery work can now only read. That isn't accurate for Claude Code's self-hosted Agent Proxy.

With `SELF_HOSTED_AGENT_PROXY_BLOCK_DANGEROUS_CLOUD_CALLS` set to `all`, or with the `read-only` type listed, BigQuery queries and jobs still go through, and they can still write or export data. A job can write to any dataset or bucket that grants the proxy's Google Cloud identity write access.

The administrator grants that identity no BigQuery roles beyond BigQuery Data Viewer and BigQuery Job User. Even those two roles still allow exports, so roles alone don't close the gap. To limit where data can go, the administrator uses VPC Service Controls.